A growth manager at a small analytics company was asked to justify engineering time for a new login method on the company's Claude plugin, the connection that lets Claude work with its app. His target for the quarter was first-time users.

The feature in question is Sign in with Claude, in beta since December 16, 2026, which lets people sign up for a supported plugin with their Claude account. Anthropic lists acquiring new users as one of its benefits for developers. The mechanism, according to Anthropic, is that it reduces drop-offs at sign-up by making it easier for Claude users to try a product for the first time. The manager can cite that as Anthropic's claim. To act on it, his developers would add Claude as a sign-in option from the plugin's MCP server.